The Unreal lifecycle workflow document in the Zoom plugin, which sits in Anthropic's knowledge-work-plugins repository, has a heading called "Wrapper-Specific Risk." The first warning under it concerns the two wrappers of the Zoom Meeting SDK for Unreal, the C++ wrapper and the Blueprint wrapper. In the document's words, "Method availability differs between C++ wrapper and Blueprint wrapper," so the two do not offer an identical set of methods.